Claude Code spend for a particular team is estimated by running a pilot. Give a small group of developers access first, and track their usage with Claude Code's cost-tracking tools, such as the `/usage` command, which reports token usage for the current session. The measurements from that group establish a baseline, and the wider rollout comes after the baseline is in place.